**Q: A method name in a Zoom Linux reference sample doesn't match the header in the SDK I downloaded. I figured the sample is working code, so I should trust it over the header. Agree?**

A: No, trust the header. The Linux Meeting SDK guide in the Zoom plugin for Claude warns that reference samples may have outdated method names. It says always to verify against the actual SDK header files, which it calls authoritative. When a sample and a header disagree about a name or signature in the Zoom Meeting SDK for Linux, change your code to match the header. In the guide's project layout, the SDK headers are copied into `demo/include/h/`.